**Role-based permissions after upgrading to Claude Enterprise**

Role-based permissions, also called role-based access controls, can be set up once an organization has migrated from a Claude Team plan to an Enterprise plan. The setup covers three things: custom roles, groups, and group spend limits. An Owner or Primary Owner of the organization is the person who can configure them. This is among the settings recommended for review after either a self-serve or a sales-assisted migration.